**Never seen HTTP 529 before. Did I send the Claude API too many requests?**

A 529 can happen because of everyone's traffic combined. Its error type is `overloaded_error`, meaning the Claude API is temporarily overloaded, which can occur when traffic is high across all users. Hitting your own organization's rate limit is reported differently, as a 429 `rate_limit_error`.

There's a second meaning if your request includes a JSON output schema for structured outputs: the 529 can indicate that the API can't compile the schema right now. Retry later in that case. When the response has no `x-should-retry` header, the SDK retries statuses of 500 and above, which includes 529.